**How do I pass `oauth_app_id` through the Anthropic SDK?**

*We use the Anthropic SDK for everything, so I figured the link-status check for our Claude Platform OAuth app would be an SDK call too. I can't get my app's client ID into it.*

The Anthropic SDK doesn't send `oauth_app_id`, the query parameter that carries your app's client ID on `GET /v1/user_profiles/{id}`. Make this beta status check with a direct HTTP request, for example cURL:

```bash
curl "https://api.anthropic.com/v1/user_profiles/uprof_01HV9Z?oauth_app_id=clid_01ABcDeFgHiJkLmNoPqRsTuV" \
  -H "authorization: Bearer $ANTHROPIC_AUTH_TOKEN" \
  -H "anthropic-version: 2026-10-21" \
  -H "anthropic-beta: user-profiles-search-2026-08-30"
```

`ANTHROPIC_AUTH_TOKEN` holds your operator service account's access token from Workload Identity Federation. Define it only where cURL runs, since the SDK and CLI would use it in place of federation.